**Worked example: an agency marketer uses the Supermetrics plugin**

Consider a hypothetical marketer at an agency who looks after several clients' advertising and has added the Supermetrics Ads & Marketing Analytics plugin to Claude from the Claude marketplace. The steps below match her needs to what the plugin's listing describes.

1. **She records the team's targets.** The `business-profile` skill saves a team's marketing targets and context so that they can be reused. It holds target CPA (cost per acquisition), ROAS (return on ad spend) and CPL (cost per lead), monthly budgets, business type, KPIs (key performance indicators), the fiscal calendar, naming conventions, brand rules and "known context".

2. **She looks across every client.** She asks "how are all my accounts doing". That question is one the listing gives for `portfolio-analyst`, which is intended for people managing several clients or accounts. It sweeps many ad accounts or agency clients for health in a single pass, and it is read-only.

3. **She checks spending.** Partway through the month she turns to `budget-pacing`. It shows how spend so far this month compares with budget across ad platforms, and it forecasts the month-end result channel by channel. The skill is analysis only.

4. **She considers regular reporting.** The listing offers agency client reports, dashboards and campaign management. It also offers daily checks, weekly reports, alerts and audits on wasted spend, search terms, ROAS, ad fatigue and budget pacing.